Before approving a new automation tool, a mobile engineer named Hana wants to know how it actually touches the buttons and text fields on a phone. Her question is about the mechanism, since she will be the one supporting it.

Android-MCP, a lightweight MCP server that bridges AI agents and Android devices, lists this under a key feature named "Native Android Integration". It interacts with UI elements, the parts of an app's user interface, through two channels: ADB, which stands for Android Debug Bridge, and the Android Accessibility API. The Claude marketplace listing names both, and it also says that agents work without relying on traditional computer-vision pipelines. ADB appears again among the minimum requirements, so Hana has to make sure it is installed and that her device is connected and authorized.